**What happens to bucket contents once Anthropic is cut off**

Ending Anthropic's access doesn't clear out an Amazon S3 bucket used as customer-owned storage for Enterprise Frontier Safeguards (EFS), a Claude Platform beta. Sealed Safety Data remains there until you delete it yourself. Transcripts and Safety Cases follow a different path: the bucket's lifecycle rules go on expiring them unless you edit those rules. The action that ends access is removal of the bucket's IAM roles, carried out in whichever tool made them, whether Terraform, CloudFormation or tooling of your own.